A documentation-site team left its link-fixing agent frozen for a long stretch while investigating odd pushes. One container still looks suspicious, and several old sessions hold drafts that the team wants to keep.

On a self-hosted Claude Managed Agents server, two jobs come before unpausing. First, stop each sandbox (the session's container or pod) that you suspect, because one that still runs can regain Git and gateway access. Second, reset idle time, since a session past its idle limit can lose `/workspace` soon after the unpause.

To reset it, an administrator waits for the agent's status to be `paused` and, just before unpausing, sends each session an update with no changes. In the Python SDK:

```python
client = Anthropic()

for session in client.beta.sessions.list(
    agent_id="agent_local_011CYm1BLqPXpQRk5khsSXrs", statuses=["idle"]
):
    print(session.id, client.beta.sessions.update(session.id).updated_at)
```